A session, in the Compliance API for Claude Enterprise organizations, is a single conversation with Claude in an app or agent such as Cowork or Claude Code. Each session has a transcript, which is the sequence of what occurred in that conversation: the prompts the user sent, the responses the assistant gave, and the tool calls along with their results.